Elation Health chose Claude for two reasons, according to Kyna Fong, its CEO and co-founder. On Anthropic's healthcare solutions page she said: "We chose Claude, powered by Anthropic, for the strength of its model and its reputation for responsible AI. That balance of performance plus trust was a decisive factor." Her statement sits among those from healthcare organizations using Claude.